**Troubleshooting: a speed change made a Claude agent feel slower**

The measurements here are from the Claude API latency test in the Claude Cookbook (November 2, 2026). Timings depend on service conditions and may not repeat exactly.

**Symptom 1: the response starts later after enabling prefetch.**

Prefetch fetches data in advance so that the agent can skip its first lookup. That shortened median (p50) task time, and it accounted for most of the p50 gain across models. Opus 5.5 at low effort with fast mode, the faster output option, saved about half a second, a large part of a task that runs only a few calls. The cost showed up at the start, since prefetch delayed the first token in every model setting:

| Setting | p90 first token without prefetch | With prefetch |
|---|---|---|
| Opus 5.5 low, fast mode | 0.65s | 0.92s |
| Sonnet 5.5 high | 0.71s | 1.69s |
| Haiku 5.5 high | 0.82s | 3.39s |

*Fix:* identify which wait the users feel. A phone line was ranked on 90th percentile (p90) time to first token (TTFT), the delay before any response, and prefetch works against that measure. A chat agent was ranked on p50 time to last token (TTLT), the time to the entire final response, and prefetch suits it.

**Symptom 2: tasks take longer after moving to a smaller model.**

Model size did not predict end-to-end speed. Haiku 5.5 at medium and high effort was the cheapest option at about $0.002–$0.003 per task, yet it was the slowest, with p50 task times of 7.0–9.7s and p90 times of 22.8–33.1s. Sonnet 5.5 had p50 times of 3.5–5.4s.

*Fix:* measure candidates on the product's own metric and take the fastest one that meets the quality bar. No configuration in the test led on every measure.